**I thought changes to my custom Claude iOS widgets always applied automatically, but one now just says "Update." Why?**

Usually a new version does install by itself, but there are two exceptions. The widget shows "Update" when the new version needs more access, or when it changes a widget that gets its content from a scheduled task or a chat. A scheduled task is what Claude sets up for content such as a morning digest. To finish the install, tap "Update" on the widget, then tap "Allow" or "Update" in the Claude app. These Home Screen widgets are a beta feature for the Pro, Max, and Ultra plans.